**Can an action handler in the email-agent demo ask the AI to write something, or is it limited to moving mail around?**

It can call the AI. In the email-agent demo from anthropics/claude-agent-sdk-demos, a handler is the async TypeScript function behind a one-click action, and its `context` argument offers `callAgent`. You pass an object with a `prompt` and `maxTokens` and await the reply. The "Summarize CEO Weekly Updates" template builds a prompt that ends with the text of the emails it found, then makes this call:

```typescript
const summary = await context.callAgent<string>({
  prompt,
  maxTokens: 2000
});
```

The email content travels inside the prompt string itself. With the `<string>` type argument, the template treats `summary` as a plain string, which it then posts to the chat and returns in its result.